The Owner role, which here covers both an Owner and the Primary Owner, handles requests to revoke a certificate authority (CA) on a Claude Enterprise MCP tunnel. Your part comes first: print the CA fingerprint on each install, so that you know which CA every one of them uses. Skipping an install is risky, since requests fail immediately wherever a revoked CA is still in use, until an Owner adds it again or you replace it. On releases before 3.0.0, ask your Anthropic account team for the fingerprint and revoke nothing until then.